**Keeping unfinished work from disappearing**

A draft that lives only as a file in Claude's isolated workspace is lost to idle recycling. There are two safe places for it: the Slack thread, or a branch that Claude has pushed to. One reply in the running thread moves the work to either and lets the task continue:

```text
Post the draft to the thread, or commit and push what you have, then keep going.
```

The prompt works because, in Claude Tag, the thread is durable while the workspace behind it is not.